`waypoints/intervention_metadata.json` is a JSON metadata file used by the clinical-trial-protocol skill in Anthropic's anthropics/life-sciences repository. The skill's Step 4 subskill, which writes the operations and statistics parts of a clinical trial protocol, updates this file as it finishes. Two changes are made: the string "04-protocol-operations" is added to the `completed_steps` array, and the `protocol_status` field is set to "sections_complete".